An analyst at a health policy nonprofit is about to link Claude to a service that supplies Medicare coverage rules, and he wonders whether he takes on any obligations by doing so. For the CMS Coverage Connector, which gives Claude access to Medicare Part B coverage policies from the CMS Coverage Database, the answer is yes. Its Claude marketplace listing warns that the server may return data governed by third-party license agreements.

Connecting is itself the act of agreement. The listing puts it this way: "By connecting to this server, you understand and agree to abide by any applicable agreements." The analyst can read agreements beforehand at https://api.coverage.cms.gov/v1/metadata/license-agreement/. The listing describes the agreements as including those available at that address, so that page is not presented as the complete set that may apply.